The Swift LSP plugin for Claude Code turns on language-server features for `.swift` files. Its marketplace listing gives four examples: code completion, jump-to-definition, find references and real-time diagnostics. These capabilities come from SourceKit-LSP, Apple's Swift language server, which the plugin integrates with Claude Code for Swift development.